**If Claude Fable 5.2 supervises at `high` effort, the team must at least beat Fable 5.2 working solo at `low`. Right?**

No, it scored lower. On Anthropic's internal defect-search benchmark (Claude Managed Agents, 130 defects planted in about 22 million tokens of code, ten runs each), a Claude Fable 5.2 orchestrator with Claude Sonnet 5.5 subagents reached mean F1 0.833 for $165 USD per run. F1 balances precision and recall. Claude Fable 5.2 alone at `low` reached 0.866 for $357 USD, and the team trailed the solo model at `medium` and `high` as well. What delegation bought was a lower bill: the team sat 7.5 points below Claude Fable 5.2 alone at `high` (95% interval 6.1 to 9.0) for 71% less. These runs were made before Claude Fable 5.2's release.